**Sorting span events in Python: a small classifier, explained**

An agent on Claude Managed Agents (beta) can be given an outcome, a goal to work toward, and the platform evaluates progress in cycles. Span events report that activity. They are observability markers for timing and usage tracking, so an application can route them to its metrics and keep them out of the conversation view. The plain Python below groups the five span types and interprets an evaluation result.

```python
MODEL_SPANS = {
    "span.model_request_start",
    "span.model_request_end",
}
OUTCOME_SPANS = {
    "span.outcome_evaluation_start",
    "span.outcome_evaluation_ongoing",
    "span.outcome_evaluation_end",
}
TERMINAL = {"satisfied", "max_iterations_reached", "failed", "interrupted"}

def is_span(event_type):
    return event_type in MODEL_SPANS or event_type in OUTCOME_SPANS

def evaluation_is_over(result):
    return result in TERMINAL
```

The first set holds the pair that wraps a model inference call. The second holds the three markers for outcome evaluation. In that group, the start event announces that evaluation began, and the ongoing event is a heartbeat sent while it is in progress.

`evaluation_is_over` takes the result of a `span.outcome_evaluation_end` event. That event completes one cycle, which is not necessarily the last. Calling `evaluation_is_over("needs_revision")` gives `False`, because that result means another cycle follows. Calling it with `"max_iterations_reached"` gives `True`, as do `"satisfied"`, `"failed"` and `"interrupted"`.

The function answers only whether more cycles are coming. An application that wants to display success needs a separate comparison with `"satisfied"`.